**Q: Getting a 400 right after I dropped the advisor from `tools` mid-conversation. Is it the leftover `advisor_tool_result` blocks?**

Those blocks are fine to keep in the history. Check instead whether you are sending earlier thinking blocks back. On the Claude Messages API, removing the advisor tool (type `advisor_20260301`, beta, through which an executor model consults a stronger advisor model) from `tools` can return a 400 error when earlier thinking blocks are included in the request. Setting `prefix_mismatch_behavior` to `"drop_block"` avoids the error. This comes up when you enforce a conversation-level budget by counting advisor calls client-side and removing the tool at your cap, so plan for the setting if you use that pattern.